**Q: Picked `max` effort in Claude Code yesterday. Gone today. Why?**

That's how `max` works. When you pick `max`, the top effort level for Claude's reasoning, in a Claude Code session, it lasts for that session only. The other levels, `low`, `medium`, `high` and `xhigh`, can be saved as your default from `/effort` or the `/model` picker in an interactive session on your machine, but picking `max` there doesn't persist.

To keep `max` across sessions, set an environment variable:

```bash
export CLAUDE_CODE_EFFORT_LEVEL=max
```

That variable comes first in Claude Code's precedence order, ahead of in-session picks, the `--effort` flag and settings. Test `max` before using it broadly, because it may show diminishing returns and is prone to overthinking.